**The Research Desk**

"The Research Desk" is a Code with Claude workshop in `research-desk/` of Anthropic's GitHub repository `anthropics/cwc-workshops`. Participants build an SEC-filings research desk on Claude Managed Agents behind a self-hosted Next.js console. They first wire up a bare agent themselves, then promote that same agent through a versioned update into a head of research. The head of research dispatches one analyst session per ticker through a custom tool that the participant's own server fulfils.